Output memory store is the term for where a Claude Managed Agents dream puts its result. A dream is a job, in research preview on the Claude API, in which Claude reorganizes an agent's memory using past sessions. The output store has its own ID and is distinct from the input store, which the job never modifies. You can inspect the output and discard it if the result disappoints, and the original memories remain as they were.